**Who generates the key when an EFS customer wants to hold their own: us, them, or Anthropic? And who uploads it?**

The work is split three ways under Enterprise Frontier Safeguards (EFS) on Claude Platform. Your customer creates a new key inside their own cloud account, using AWS KMS, Google Cloud KMS or Azure Key Vault, and sends you its details. You, the platform company that serves them through Claude, register that key with Anthropic. Anthropic then uses it to encrypt certain data at rest.

The details you receive depend on the cloud: an ARN for AWS KMS, the full resource name for Google Cloud KMS, or the vault URI, key name and tenant ID for Azure Key Vault. While EFS is in beta, speak with your Anthropic account team before you register it.